**`--renew-before=720h` and `--output=dir:/data` in MCP tunnel renewal**

`--output=dir:/data` and `--renew-before=720h` are the flags passed to `renew-cert` when you renew a Claude Enterprise MCP tunnel's server certificate on Docker Compose:

```bash
docker compose run --rm -T setup renew-cert --output=dir:/data --renew-before=720h
```

The command applies to a certificate issued by the setup component. Run it from the install's deployment directory on the first host, never on an added host. Added hosts receive the new certificate when you copy it to them afterward.